**Q: For a non-promptable hiking-trail finder on Claude, my structured outputs schema returns trail IDs plus a "why we picked this" string. Does the schema count as my output limit?**

The trail IDs do, and the string doesn't. Structured outputs limit a non-promptable offering when Claude returns values that your code looks up, such as product IDs or your trail IDs, so what customers see is your own data and not free text. An open text field in the schema isn't a limit, and "why we picked this" is one. Drop it, or show descriptions stored in your own trail records. One caveat: if you use a customer-managed key, check what it turns off or changes, because that includes structured outputs with some models.